Human Resources, a plugin for Claude found in the marketplace on claude.com, can be used for compensation analysis. To show what that looks like, the listing offers the prompt "Benchmark our senior engineer compensation against market data." In this example the user picks a role, senior engineer, and asks for the organization's own compensation for that role to be compared with market data.